A quilt designer wants a repeating square built from triangles and circles, in four colors she has already picked. She wants to name each shape and say how often it repeats, then keep the result somewhere she can find it later.

Image Generator, a plugin in the Claude plugin marketplace made by MegaScenes, is built for this kind of shape illustration. It assembles a modular pattern tile from four explicit inputs: shapes, repetitions, layout and palette. Those match what she has already decided: her triangles and circles are the shapes, her counts are the repetitions, their arrangement in the square is the layout, and her four colors are the palette. The finished tile is saved in her MegaScenes library. To get the plugin, she uses the "Add to Claude" button on its marketplace listing.